`ZOOM_CLIENT_ID`, `ZOOM_CLIENT_SECRET`, `ZOOM_ACCOUNT_ID` and `ZOOM_SUBSCRIPTION_ID` are the four standard `.env` keys that the websockets skill lists for Zoom WebSockets integrations. That skill belongs to the partner-built Zoom plugin for Claude, kept in the GitHub repository anthropics/knowledge-work-plugins. The first two keys carry the OAuth app identity and secret, the third is used for the account-level token grant in Server-to-Server OAuth mode, and the fourth holds a persisted subscription identifier.

```
ZOOM_CLIENT_ID
ZOOM_CLIENT_SECRET
ZOOM_ACCOUNT_ID
ZOOM_SUBSCRIPTION_ID
```